**After our summarizer ran, the Claude API header gave pattern `unknown` with kind `blocks_replaced`. Does that mean a bug on Anthropic's side?**

No, it points at your history. Preserved thinking checks that the conversation before a replayed `thinking` block is unchanged. Pattern `unknown` with kind `blocks_removed` or `blocks_replaced` means the history was shortened in a way the API doesn't name more specifically, or that several edits happened at once.

Compare the two request bodies to see which messages were removed or replaced, then apply the fix for truncation or compaction. The options include server-side compaction or context editing, simple compaction (a summary plus the new turn, with nothing older replayed), on-demand compaction under the `compact-2026-09-04` beta, or stripping the retained turns' thinking as a recorded decision.